**Case Study: One Sonnet Setting, Two Platforms**

A company runs the same report generator in two deployments. The first calls the Claude API, and the second calls Amazon Bedrock through `bedrock-runtime`. Both were built on Claude Sonnet 4.5. After Nov 30, 2026, the first can no longer reach the model, while the second carries on.

The reason is scope. Claude Sonnet 4.5 (`claude-sonnet-4-5-20250929`) retired on that date under a schedule shared by four platforms: the Claude API, Microsoft Foundry, Claude Platform on AWS and Claude Models on Google Cloud (Anthropic managed). Amazon Bedrock keeps a schedule of its own, as does Claude Models on Google Cloud (Google managed), and `bedrock-runtime` still serves this model. The AWS name alone doesn't settle the question, because Claude Platform on AWS follows the shared dates and Amazon Bedrock does not.

An engineer proposes rolling the Claude API deployment back to an earlier Sonnet. Every candidate is already retired there:

| Model | Full ID | Retired |
|---|---|---|
| Claude Sonnet 4 | `claude-sonnet-4-20250514` | Jun 15, 2026 |
| Claude Sonnet 3.7 | `claude-3-7-sonnet-20250219` | Feb 19, 2026 |
| Claude Sonnet 3.5 | `claude-3-5-sonnet-20241022` | Oct 28, 2025 |
| Claude Sonnet 3.5 | `claude-3-5-sonnet-20240620` | Oct 28, 2025 |
| Claude Sonnet 3 | `claude-3-sonnet-20240229` | Jul 21, 2025 |

The deployment has to move forward instead. Claude Sonnet 4.6 is a previous-generation Sonnet that is still listed among the current models. It has a 1M context window and 128K max output tokens, and adaptive thinking is the recommended way to have it think. The current Sonnet is Claude Sonnet 5.6, `claude-sonnet-5-6`.